A single constant holds the expected log name in a checker written for a group of cooking schools, each a child organization using a Claude-based lesson planner. The value was copied from the first school, and it matches nothing for the second.

That name is the origin of an Access Transparency transparency log, the signed, append-only record of access events available in beta to eligible customers through the Compliance API. Sharing a parent does not mean sharing a log: each child organization has a different log and a different origin, in this form:

```
axt.anthropic.com/<your organization UUID>
```

The fix is to build the expected origin from each school's own UUID. It can be stored safely, because an origin never changes for the life of the organization. Anthropic's verifier, `axt-verify`, enforces the separation too: a state file that belongs to another origin causes exit status `2`.